Every answer a plant geneticist gets from AI reads like an introductory textbook. Her workaround is a long paragraph about her project, kept in a notes file and pasted at the top of each new conversation.

AI Fluency for Scientists (beta), a Claude Academy course, explains the symptom: AIs tend to give generic answers unless they have context about your work. The section "Give AI the context and goals it needs" shows what an AI needs to know to be helpful and how to make that context persist between sessions. By its end she would have an AI that already knows her research, her methods and her goals, plus five experiments to try with it. The course describes the result as a workspace where Claude already knows her research, so she can stop explaining it.